Two founders building a meeting bot need it to control a Zoom call while it is running and to obtain the tokens it uses to join and record locally. One of them asks which permissions to request. The in-meeting features table of the granular OAuth scopes reference, part of the Zoom plugin (a partner-built Claude plugin in Anthropic's knowledge-work-plugins repository), has the names. Using in-meeting controls takes `meeting:update:in_meeting_controls`, and getting a meeting's token takes `meeting:read:token`. Both are listed with `:admin` and `:master` variants as well. Getting a meeting's join token for local recording is a separate endpoint with a separate scope, `meeting:read:local_recording_token`. That scope is listed unsuffixed and as `meeting:read:local_recording_token:admin`, with no `:master` variant.